`withRole()` on a message object in the Claude API PHP SDK for API version `2026-10-21` accepts only the string. Passing a case of the `Role` enum throws a `TypeError`. The way to give a message a different role is to construct the class for that role. Arrays are more lenient: a `'role'` key holding a `Role` case still works, though the static analyzer PHPStan now reports it, so the string is the form to write.

```php
AssistantMessageParam::with('Hello');
['role' => 'user', 'content' => 'Hello, Claude'];
```